`--redo` is a flag of the `cold-start-interview` skill in Anthropic's `ai-governance-legal` plugin. It re-runs the full interview and overwrites the practice profile, the file that records how the AI governance team works:

```
~/.claude/plugins/config/claude-for-legal/ai-governance-legal/CLAUDE.md
```

Without the flag, the skill treats a populated profile as already configured, and it tells Claude to confirm with the user before overwriting that file.